**Using `workflow_run_phase_id` and `phase_started_id` together**

`workflow_run_phase_id`, present on both `workflow_run.phase_started` and `workflow_run.phase_ended` in Claude Managed Agents (beta), finds a phase's name in the `phases` of `workflow_run.created`. `phase_started_id`, on the end event, equals the `id` of the start event it closes. Phases are the named stages of a workflow run, an execution of the agent's multi-agent program. They run one at a time, in listed order, each at most once, but the API does not guarantee it. Handle several open phases, unlisted phases, and listed phases that never start, even in a completed run.